**`Not acknowledged` subscription status in the MCP Inspector**

`Not acknowledged` is one state of the stream-status badge that the MCP Inspector shows for resource subscriptions on modern-era connections (MCP revision 2026-07-28). It means the server replied to `subscriptions/listen` with a plain result and never sent `notifications/subscriptions/acknowledged`, the notification that confirms a modern subscription. Unlike a dropped stream, where the Inspector re-sends the listen request, this case gets no retry from the Inspector.